**Schema for parsing config files with unknown setting names?**

*Claude API, structured outputs. Each file has different settings. A map won't work. Alternative?*

Turn the setting names into data. Structured outputs (schema-constrained JSON from Claude) need `additionalProperties` set to `false` on every object, so only keys listed in the schema can be returned. An array avoids the problem, because each item has the same two fixed keys while their contents vary:

```json
{
  "type": "array",
  "items": {
    "type": "object",
    "properties": {
      "key": { "type": "string" },
      "value": { "type": "string" }
    },
    "required": ["key", "value"],
    "additionalProperties": false
  }
}
```

A setting such as `timeout=30` becomes one item with `key` set to `"timeout"` and `value` set to `"30"`. Your code can then build a dictionary from the array. Some schema rules and limits differ on Claude 5.5 and earlier models.